**`context.scaffold_script` in Claude Code plugin evals**

`context.scaffold_script` names a Bash script in the case directory that runs in the empty workspace before Claude starts, to create fixture files or a git repository. The field exists only in `case.yaml`. The script runs only when `claude plugin eval` is passed `--scaffold`, and it gets a minimal environment and a 120-second limit. A non-zero exit fails the run. Claude Code v2.1.269 or later is required.

```yaml
schema_version: "1.1"
name: summarize-diff
context:
  scaffold_script: setup.sh
```